**Amazon EventBridge Scheduler and the `usage` field as substitutes**

Amazon EventBridge Scheduler can start sessions on a schedule for Claude Managed Agents on Amazon Bedrock (beta), and it is the replacement for scheduled deployments, which Bedrock doesn't provide. The session's `usage` field (`Usage` in C# and Go) fills a similar gap. Session budgets aren't available on Bedrock, so your application tracks `usage` for each session instead of setting a budget.